**Risk detection broke on our self-hosted Managed Agents server. Should I just restart it and see?**

Search the server log first, and restart only after that. The command depends on how you run the server.

On Docker Compose, this shows the logs for the `migrate` and `cma-server` services:

```bash
docker compose logs migrate cma-server
```

On Kubernetes, use:

```bash
kubectl -n cma-server logs -l anthropic.com/role=server --tail=-1 --prefix
```

Many risk detection problems leave a specific line in the log, such as `risk_detection.serve stays off`, `the database has not applied`, or `call failed`. Finding that line tells you which fix applies to your server.